CPU graphs at a weather-data provider show a pod still busy ten minutes after the team halted its map-tile agent. The agent's `status.type` reads `paused`, and the engineer had been ready to close the incident on that basis.

On a self-hosted Claude Managed Agents server, `paused` covers only what the server has recorded about the agent's own sessions. Some work can continue, so the engineer should check which containers or pods still run. A sandbox can outlast `paused` in three cases. Its session may be terminated, archived, or deleted. Its worker may have lost contact with the server. Or someone may have force-stopped its work item, which code inside the sandbox is able to do.

A pause also can't stop a compromised sandbox. If the busy pod is one of the agent's sandboxes, the engineer might need to stop it directly on the server.